"Can I kill the old credential now?" asks the administrator of a landscaping company's crew-scheduling assistant. Two of the three servers behind it have been switched to a fresh credential, and the third is booked for Monday.

The answer is not yet. The assistant uses an MCP tunnel in Claude Enterprise, and each server runs an install of the tunnel stack, whose tunnel client reads a connect token at startup. An install disconnects when its token is revoked, so revoking today would cut off the third server.

The old connect token stays active while the developer switches the remaining install. Only when no install uses it does an Owner (Owner or Primary Owner) revoke it in claude.ai. This order is for a planned replacement. A leaked token calls for the leaked-credential response instead, even on a research preview tunnel.